Finding an address, planning a driving route, working out a travel time, or computing the area reachable within a given travel time are all tasks that can go into a map, dashboard or location app that Claude builds on request. The user describes the result they want, and the data is live data from Mapbox. This is how the Claude marketplace listing presents the Mapbox connector.